**We still have a workload on an older Claude 4 model. What does the automatic tool prompt cost in tokens there?**

Claude Opus 4.1, Claude Opus 4 and Claude Sonnet 4 share the same counts. The special system prompt that is included when a request uses `tools` takes 313 tokens with `tool_choice` of `auto` or `none`, and 315 tokens with `any` or `tool`, assuming at least one tool is provided. These models are retired with exceptions: Claude Opus 4.1 remains on Claude Models on Google Cloud (Google managed) and Bedrock, while Claude Opus 4 and Claude Sonnet 4 remain on Claude Models on Google Cloud (Google managed).